# What a custom skill for Claude is made of

A custom skill is a folder. It holds a `SKILL.md` file of instructions and may also hold scripts and reference files. Claude loads the skill when a task matches the skill's description. The format follows the Agent Skills specification, published at agentskills.io/specification.

**The folder.** The folder is named after the skill, and its name must match the `name` field inside `SKILL.md`. A skill that declares `name: brand-guidelines` therefore lives in a directory called `brand-guidelines/`. Only `SKILL.md` is required. Three subfolders, `references/`, `assets/` and `scripts/`, are optional and store material that `SKILL.md` points Claude to.

**The file.** `SKILL.md` has two parts. The frontmatter, a block of metadata between two `---` lines, names and describes the skill. The body below it contains the instructions.

```markdown
---
name: brand-guidelines
description: Apply Acme Corp brand guidelines to presentations and documents, including official colors, fonts, and logo usage.
---
Use these guidelines whenever you produce a document or deck for Acme.
```

The two parts do different jobs. Claude reads the `description` to decide whether the skill applies to a request. Once it does apply, Claude follows the body. In this example, a request for an Acme presentation matches the description, and the instructions beneath the frontmatter then guide the work.

**Reuse.** An author writes the skill a single time. From then on, Claude applies it to each request that matches the description. This holds for the author and also for anyone with whom the author shares the skill.